**Planned production time as a site setting**

Scheduled shift hours, less the time a given plant chooses to exclude (planned maintenance windows, breaks and scheduled changeovers are the examples), make up planned production time. The value is not derived; each site has its own configured definition. Dividing run time by this figure yields the availability component of OEE:

```
Availability = run time / planned production time
```

This is how `reference/oee.md`, used by the `daily-production-report` skill in Anthropic's Claude for Manufacturing plugin, sets out availability and its denominator.